**`web_fetch` URL sources that count and those that do not**

`web_fetch` in Claude Managed Agents was restricted on October 7, 2026 to URLs that have already appeared in the session, lowering the risk of data exfiltration.

- **Examples that count:** the text of a user message, a `web_search` result, a page `web_fetch` returned earlier.
- **Not enough alone:** Claude's own output, the agent's system prompt, an attached document, or output from a tool such as `bash`, `read`, or an MCP tool.

A URL known only from the second group produces a `url_not_in_prior_context` error result. Send such a URL in the text of a `user.message` event.